**Q: My billing script treats a compacted turn on Claude Haiku 5.5 as one prompt with one price tier. Is that accurate?**

No. With compaction at a token threshold on the Messages API, a compacted turn has two priced parts: the summary of the conversation and the reply. Each part is priced by the size of its own prompt. On Claude Haiku 5.5 this matters because prompts over 100,000 tokens are billed at long context prices.

Anthropic's October 21, 2026 test shows how often each part crossed that line. With the default 150,000-token trigger, every 45-request session had all 3 of its summaries and 15 of its 45 replies on prompts over 100,000 tokens. Have your script check the summary's prompt and the reply's prompt separately.